A freelance developer has agreed to build a museum an agent that answers exhibit questions and learns from each session. She has read about the idea and now simply needs to know where to begin.

Anthropic gives two starting points for deploying a first agent with memory on Claude Managed Agents. One is the Claude Console. The other is Anthropic's CLI, a command-line tool that was new when memory was announced. Either route deploys the agent, and Anthropic points to its documentation for learning more. Memory on Managed Agents was released in public beta on the Claude Platform, which she should mention to the museum. After deployment, the Console remains useful, because memory updates surface there as session events that let developers trace what an agent learned and where it came from.